**We negotiated a discount for Claude on Bedrock. Both products are on AWS, so it carries over to Claude Platform on AWS, correct?**

Don't count on that. Negotiated discounts do not move automatically between Amazon Bedrock and Claude Platform on AWS, and the same is true of AWS Marketplace private offers. AWS is the invoicing party on both platforms, but that doesn't make the commercial terms shared.

To get terms in place for Claude Platform on AWS, work with your Anthropic account representative. It makes sense to open that conversation while you are still planning the migration, so that any cost estimate for the new platform rests on terms set up for it and doesn't assume your Bedrock discount applies.